A homemade log for a Claude-based trivia fact-checker lists only dates and scores, so nobody can tell what was changed, how slow it got, or what it cost. Claude's eval hill-climbing loop, which reruns a fixed eval after each change, defines a status table with one row per round and round 0 as the baseline. Its columns are round, change (one line), test, train, s/turn, out toks, tool calls, `$/run` and spend. Below it, a line names the best round so far and the next change to try. With illustrative numbers:

| round | change (one line) | test | train | s/turn | out toks | tool calls | $/run | spend |
|---|---|---|---|---|---|---|---|---|
| 0 | baseline | 0.62 | 0.60 | 19.8 | 480 | 3.1 | $2.60 | 2.60 |
| 1 | when-to-search rule | 0.70 | 0.73 | 19.5 | 492 (1.0×) | 4.2 (1.4×) (up) | $2.97 (1.1×) | 9.70 |

Best so far: round 1 (test 0.70). Next: combine the round-1 rule with `effort=medium` and re-check latency.